A high school science teacher has limited free time over the summer and one question about any course she is offered: why this one, for someone in her job? A title alone does not tell her enough to commit.

Path Finder, the final step of the Learn with Coursera plugin in the Claude plugin marketplace, is designed to answer that question. It reviews course curricula, validates the fit for the user's role, and recommends a concrete next step. The recommendation comes with ratings, key topics, and a reason the course fits the user's specific situation.

She reaches Path Finder after two earlier steps, in which the plugin diagnoses her needs and then delivers matching content from Coursera's catalog. The Coursera connector has to be enabled for catalog search and content delivery.